`/task-management` is a skill included in the Productivity plugin for Claude Cowork. Its job in week-ahead prep is to track the prep tasks, and the owner of each, that come out of the week-ahead briefing, which is the document covering next week's meetings. It complements `/start`, the skill that walks the calendar and writes the per-meeting briefs.